Lena is setting up a CI job at an insurance company that will roll a shared Plugin back when a release goes wrong. The secrets form asks which key the job needs and with what permission.

For the Update Plugin endpoint of the Claude Plugins API, `POST /v1/organizations/plugins/{plugin_id}`, the accepted credential is an Admin API key with the `write:plugins` scope. The endpoint changes which stored version of an organization-owned Plugin members are served. The key travels as a bearer token, with the environment variable holding that Admin API key:

```bash
-H "Authorization: Bearer $ANTHROPIC_API_KEY"
```

A job holding this key can pin a Plugin's served version, which cannot currently be undone. The Plugins API is open to Claude Enterprise organizations only, not to Claude Platform (Claude Console) organizations or organizations with HIPAA readiness enabled.